Luis, a school's curriculum coordinator, returns from a week away to hundreds of unread messages. Claude was just added to the workspace, and since no tools have been connected, he assumes it can't help yet. Claude Tag already can. From the moment Claude is in the workspace, it works from the messages, files and discussion in the channel. Luis can tag Claude to read through a thread or channels and tell him what matters. He can ask it to find something specific, such as the agreed exam date, and Claude shows where the answer came from. It can turn a discussion into something concrete to work from, which he can take over or keep refining in the thread. It can also run ongoing work that he sets up once, until he stops it.